**Q: Am I right that the scheduled tasks list in Claude Code on the web can flag a failed run now?**

Yes. Claude Code 2.1.334 improved scheduled task status in Claude Code on the web. The list can say three things about a cloud task's last run: that it failed, that it didn't run, or that it needs input. For the cause of a failure, History can say why a run failed. In practice, the list is where you spot that a cloud task's most recent run had a problem, and History is where to look for the reason.